A team with a batch job on GCE and a web backend on App Engine may want each to reach the Claude API under its own match conditions. With Workload Identity Federation, the team writes a separate federation rule per workload and keeps a single issuer. Both jobs receive tokens from `https://accounts.google.com`, which also covers Cloud Run, Cloud Functions and GKE with Workload Identity, so the rules are what differentiate them.